**A comment warning on attestations that have no comment**

Every attestation on the claude.ai Security posture page can show a warning about a comment at once, including attestations that have none. Its presence therefore does not prove that a given attestation has a comment. Role is not the explanation either, because the warning is independent of role and even an Owner might see it. The warning that behaves this way is the one saying that an attestation may have a comment that couldn't be loaded.